# Decision Guide: Where an MCP Enterprise Requirement Goes

The MCP Enterprise Interest Group (Enterprise IG) collects requirements from enterprises that run Model Context Protocol (MCP) in production and passes them to other groups. The subject of a requirement decides the destination. Working Groups are abbreviated WG and Interest Groups IG.

**Is it about authentication or authorization?** Needs such as identity provider (IdP) integration, On-Behalf-Of (OBO) token exchange flows and Rich Authorization Requests (RAR) are gathered by the Enterprise IG and given to the Authorization IG as input for its specification work. The Enterprise IG does not itself propose changes to the auth protocol.

**Is it a transport-level need?** Non-functional requirements such as latency and horizontal scaling are bundled and delivered to the Transports WG.

**Does it concern an extension other than authorization?** These requirements are bundled for the Extensions WG.

Two further topics are shared with another group, and the angle of the question shows which group focuses on it.

| Shared topic | Enterprise IG focus | Other group | That group's focus |
| - | - | - | - |
| Runtime security, tool poisoning, credential management | Organizational and governance dimensions | Security IG | Threat models and protocol-level mitigations |
| Gateway and proxy behavior patterns | Enterprise deployment context | Gateways IG | Technical gateway specifications |

A practitioner who wants to describe how an organization governs credentials for its MCP servers fits the Enterprise IG, while one who wants a threat model for tool poisoning fits the Security IG. Likewise, an account of MCP traffic passing through a company's load balancers is deployment context for the Enterprise IG, and the technical specification of gateway behavior is the Gateways IG's focus.